When a Model Context Protocol server needs to hand an interactive interface to the host application, the extension designed for that job is MCP Apps. Its origin is proposal number 1865, known as SEP-1865, an Extensions Track document dated 2025-11-21 that went on to reach Final status. The proposal adds this capability as an extension to MCP, following the extension approach of SEP-1724.